Once a new connect token sits in its own Secret, the previous connect token Secret is left over on a Helm install of a Claude Enterprise MCP tunnel. Remove it during the cleanup after the domain or ID fix, using the name you noted from `tunnel.connectTokenSecret` before switching. If you never stored a new token, this step doesn't apply. Take care not to delete the Secret that carries the install's name, which is `mcp-tunnel` unless you chose another.